A support team that automates ticket assignment cares about what it pays per request, how reliably tickets get the correct label, and how long it waits for a response. These concerns trade off against one another. Weighing those three factors (cost, accuracy, and response time) is how a developer decides which Claude model to use for ticket routing through the Claude API.